Taking a social media post from first idea to publication, and then from publication to results, can be done within a single Claude conversation. Its marketplace listing says that this is what the Ordinal connector makes possible, because it lets Claude operate inside the user's Ordinal workspace. Ordinal is described there as the LinkedIn-first social media platform for B2B teams.